Calling the Claude API from a Ruby script through Anthropic's SDK takes two setup steps: getting the library onto the machine and loading it into the program. The first step is a `gem install` command and the second is a `require` line in the script. Both refer to the package by one word, `anthropic`.

```bash
gem install anthropic
```

```ruby
require "anthropic"
```